**Is there a way to look at my Xero numbers without leaving a Claude chat?**

Yes. The Claude marketplace has a Xero plugin, and its tagline is "Access your Xero financials from any conversation." Once you add it to Claude, you can ask about figures such as your P&L (profit and loss), your cash position, your outstanding invoices and your top customers, and get the answers inside Claude. The listing ends that list with "and more," so those four items are examples, not the complete range of what you can check. A typical use would be asking Claude, partway through another conversation, what your cash position looks like or which invoices are still unpaid.